**Can a Claude API batch retry refusals through `fallbacks`?**

No, because batches don't take that setting. The failure looks different depending on betas: an errored result for the request when no `server-side-fallback` beta is in use, or a 400 error at batch creation, naming the request, when one is. Processing code has to locate refusals itself, and error filtering won't find them, as their `result.type` is `"succeeded"`. Each one is identified by `stop_reason: "refusal"` on its message, alongside the usual `stop_details`.